**Q: Can the Claude sidebar in Google Sheets or Slides just answer questions? I don't always want it changing things.**

It can. Claude for Google Workspace, the beta sidebar extension for Google Docs, Sheets, and Slides, answers questions about the open document, spreadsheet, or deck without editing anything, and its answers cite where they came from. In a spreadsheet you might ask "What changed between the Q2 and Q3 tabs?", and in a deck, "Which slides mention pricing?" The connectors that your organization has already set up in Claude are also usable from inside the sidebar, so you don't need to leave the file to reach them. The extension requires a Pro, Max, Ultra, Team, or Enterprise plan.